**Finding out who created a session, and failing when the claim is missing**

A wrapper script in a Claude Code self-hosted environment (Team and Enterprise, public beta) sometimes needs the session creator: an email address when one exists, or else the subject in `user:<id>` or `agent:<id>` form. It also needs to stop if no value turns up. With `jq -r` alone, an absent claim becomes the text `null` with exit status zero, and later steps receive it unnoticed. The fix is `jq -re`, fed by the runner's `self-hosted-runner decode-token` subcommand.

```bash
creator=$("$CLAUDE_RUNNER_CLAUDE_BIN" self-hosted-runner decode-token | jq -re '.act.email // .act.sub') || exit 1
```